**Q: New to this. I don't want stats, I just want to read what each person actually wrote on my Jotform form last week. I think Form Creator has a separate skill for that?**

It does. The `list-submissions` skill in Form Creator, the Jotform plugin in the Claude marketplace, shows the responses a form received. Its listing gives the latest entries and the entries from a date range as examples, so last week's responses fit the date-range case. The skill is meant for times when the user wants to see or read individual submissions, a submission being one response sent through the form. Questions about counts, averages, trends or a summary belong instead to the plugin's `analyze-submissions` skill.